**Am I right that Claude for Manufacturing's inspection-to-capa chain can still draft an 8D when it can't get at our plant's own template?**

You are. An 8D is the eight-discipline corrective-action report drafted at step 6 of the chain. If the plant's 8D template is not available, the `inspection-to-capa` skill in Anthropic's Claude for Manufacturing plugin tells Claude to use the standard eight-discipline structure and to flag that the controlled template was unavailable. The draft gets written, and the reader is told that it is not in the plant's controlled format. At step 6 the skill has D1 to D5 and D7 populated from the evidence, while D6 and D8 stay as structured placeholders because they need a real-world outcome and a human signature.